**`NOT WIRED` means stop measuring**

`NOT WIRED`, accompanied by exit code 1, is how the Python script `drop_block_probe.py` signals that its self-test edited the first user message, replayed a `thinking` block, and received no drop from the Claude API. On a model with preserved thinking, Claude Fable 5.1 for example, that edit should invalidate the block. The missing drop shows that the check is not running for the request. Work should halt there, since every figure gathered afterward would be meaningless.